Mentioning Claude Tag in Slack starts a session that an agent owns, so its record in the Claude Enterprise Compliance API remote session list has no owning user: `user` is `null`. Finding the person behind it depends on `started_by_user`, which is filled in only if a human starter was recorded and may therefore be `null` for Claude Tag. The owner itself appears as an ID beginning with `cagt_`, held in `agent_id`.